A 25-40% improvement in core business metrics, measured against other AI models, is the headline result that Anthropic reports for ASAPP, a company that builds AI for contact centers. The gain refers to key business outcomes in production, and its size depends on the use case. It applies to ASAPP's GenerativeAgent customer service product running on Claude, accessed through Amazon Bedrock.